**Q: I import commodities into the EU and someone mentioned there's a Claude plugin for the deforestation rules. What does it actually do?**

That is the EUDR compliance plugin, listed in the Claude marketplace at claude.com/marketplace/plugins/eudr-compliance. EUDR stands for the EU Deforestation Regulation. According to its listing, the plugin does three jobs. It checks farm plots for forest loss after the regulation's cut-off. It finds the Article 9 information that is missing for each supplier. It also prepares a signed Annex II Due Diligence Statement. The listing cautions that some of the plugin's tools do more than read data: preparing a statement, for example, spends credits and publishes a 7-day share link.